**Gating CI on tool-schema portability with the MCP Inspector CLI**

Exit code `6` from the MCP Inspector CLI means an MCP server's tool schemas contain at least one error-severity portability problem. A plain `tools/list` call gives just a one-line count of such problems. To see the path, issue and suggested fix for each on stderr, and to get the failing exit code, add `--strict`. JSON consumers using `--format json` read the findings in the `schemaFindings` part of the output. Replace `<server>` with a stdio command, a URL or a config entry:

```bash
mcp-inspector --cli <server> --method tools/list --strict > /dev/null
```